After switching laptops, Andre, a policy writer, sees both of his projects, but only one has its files. That one lived in `Claude/Projects`, while the other's folder was on his desktop.

This follows from how Claude Desktop for Claude for Government builds the export zip file used to move data between computers. The file includes your projects and their instructions. It includes a project's files only when the project's folder is directly inside Claude Desktop's `Projects` folder, which by default is `Claude/Projects` in your home folder.

Two steps follow on the new computer. Claude doesn't follow imported instructions until Andre accepts them, so he opens the project and clicks **Review instructions** to edit and save them, or **Use as is**. To use the project's files in Chat, he adds the folder again and starts a new chat.